**`read_only` store directories: what resets a locally changed file**

A `read_only` memory store's directory in a Claude Managed Agents self-hosted sandbox (beta) can hold a file that `bash`, a custom tool or an MCP server altered. The alteration persists until one of these occurs:

- The store receives a new version of that memory, and the worker's next sync writes that version over the file.
- The worker finishes with the session and removes the whole directory.

The worker is the process on your host that downloads each store and syncs it. Until either event happens, the file stays changed, and the change is never uploaded.